A platform lead at a logistics company runs five different agents on the Claude Agent SDK, from a folder lister to a root-cause investigator, and wants each to think about as hard as its job deserves. The `effort` option, available in the Python and TypeScript SDKs, has five levels that map onto such jobs:

- `"low"`: minimal reasoning and fast responses, for listing directories and looking up files.
- `"medium"`: balanced reasoning, for standard tasks and routine edits.
- `"high"`: thorough analysis, for debugging and refactors.
- `"xhigh"`: extended reasoning depth, for coding and agentic tasks, on the models that support this level.
- `"max"`: maximum reasoning depth, for multi-step problems that need deep analysis.

The folder lister gets `"low"`, the refactoring agent gets `"high"`, and the multi-step investigator gets `"max"`. Support for the effort parameter depends on the model, so the lead checks each one.